A postdoc preparing to start her own lab is asked in interviews what her niche will be. She has built tools, run experiments and written some code, and she cannot say which kind of work is really hers.

A map for this appears in the Intuition Pumps reference of the scientific-problem-selection skill, part of Anthropic's Bio-Research plugin. It says research advances generally fall into one of three categories, which it calls pillars: Perturbation, Measurement, and Theory/Computation. Each pillar has two dimensions, Logic and Technology. In Measurement, for instance, Logic means novel applications of existing measurement tools, and Technology means new measurement capabilities. According to the reference, understanding which area resonates with a scientist can help identify their niche and guide ideation. The postdoc can place her past projects among the three pillars and two dimensions and see which one draws her.